**Outcomes reached without a verdict from your server (Inference hooks file checks, beta)**

An upload in a Claude Enterprise organization can be settled while the AI security server hears nothing about it. A file that exceeds the size limit is one Anthropic may refuse directly, and a file outside the coverage of file checks is one it may let through. Neither produces a file frame, the request Inference hooks normally sends for an upload. A third case arises when content must be sent but Anthropic is unable to read the file: again there is no frame, and the outcome follows the organization's **Failure handling** setting.